Before a client meeting, a financial advisor has to weigh several alternative investment products against one another. He is a CAIS platform user, the products are all available on CAIS, and he has little time to work through what each asset manager has supplied.

CAISey, listed in Anthropic's Claude marketplace, is meant for someone in his position: financial advisors who are CAIS platform users. Its listing says that it helps them "quickly evaluate and compare alternative investment products available on the CAIS platform." It does so, according to the listing, with plain-language information drawn from materials made available by asset managers.

The listing therefore tells him both the scope and the origin of what he would read. The products covered are those available on the CAIS platform, and the information comes from the asset managers' materials.